**Matching a task to a Claude Desktop mode in Claude for Government**

Someone who only wants a simple conversation with Claude should use Chat. When the work is a longer task that needs a local workspace folder, Cowork is the fit. A developer building software belongs in Code. These three options, covering conversation, folder-based tasks, and development, are what the Claude Desktop application provides to agencies on Claude for Government.